A lead agent may redirect a helper just as that helper is wrapping up, and the message should not vanish. In the Claude Cookbook's Python multi-agent latency example, a helper that stops with `end_turn` checks for mail first; if some came in, it receives it as a user message and keeps working. This check applies only to helpers and only to `end_turn`, and it is done by `hub.drain`. After that, the helper's last text reaches the lead's inbox automatically, labeled "(final report)", through `hub.post`.

```python
if report_to:
    hub.post(name, [report_to], f"(final report)\n{final}")
```